`between_tools` on Sonnet 5.5, thinking off on Haiku 5.5, and lower effort are the three ways the Claude Cookbook on latency optimization lists for keeping an agent's first call from thinking on the Claude API. The goal is a shorter time to first token (TTFT), the wait before any response appears. Two of the options are tied to a model: `between_tools` is the one given for Sonnet 5.5, and turning thinking off is the one given for Haiku 5.5.